**Q: I'm on Claude's Free plan and mostly use my phone. I believe interactive connectors still cover me. Do they?**

Yes, both your plan and your device are included. Anthropic's announcement dated January 26, 2026 says that interactive connectors (MCP Apps) are available in Claude on mobile, web and desktop. The plans it names are Free, Pro, Max, Ultra, Team and Enterprise. It adds that they are also available on Claude Cowork. Interactive connectors are work tools such as Asana, Slack and Figma that open directly inside a Claude conversation. To begin, go to claude.ai/directory and connect to apps under the "featured" section.